**MCP says `inputSchema`, the agent wants `input_schema`. Is there more to convert than the casing?**

Very little. For Claude Managed Agents (beta), an MCP tool's `name`, `description` and `inputSchema` go straight into a `"type": "custom"` entry as `name`, `description` and `input_schema`. In Python:

```python
from typing import Any, cast
from anthropic.types.beta import BetaManagedAgentsCustomToolParams
from mcp import types

def to_custom_tool(tool: types.Tool) -> BetaManagedAgentsCustomToolParams:
    return {
        "type": "custom",
        "name": tool.name,
        "description": tool.description or tool.name,
        "input_schema": cast(Any, tool.inputSchema),
    }
```

The `or tool.name` covers tools without a description, and the cast hands over the schema untouched. Most schemas pass, though reference keywords such as `$ref` are rejected and must be inlined. This converter sets no `permission_policy`, so add one to each tool; custom tools otherwise default to `always_allow`.